A regional endpoint, also labeled CRIS, guarantees that Claude traffic on Amazon Bedrock (`bedrock-runtime`) is routed through specific geographic regions. That guarantee makes it the required type when data residency or compliance rules apply to the workload. Its counterpart, the global endpoint, sends each request dynamically to regions with available capacity, which yields maximum availability and uptime. Global is the recommended type, and it suits applications that are flexible about data residency.